A developer connecting a text-to-speech engine to a Windows meeting app has a buffer of sound and is unsure whether to pass its size as a number of samples or a number of bytes. The Zoom Video SDK method that takes the audio is `IZoomVideoSDKAudioSender::send()`, and the Zoom plugin's "Send Raw Audio" example in anthropics/knowledge-work-plugins gives its signature:

```cpp
ZoomVideoSDKErrors send(
    char* data,        // PCM audio buffer
    unsigned int length,    // Buffer size in bytes
    int sampleRate         // Must be 32000
);
```

`data` points to the PCM audio buffer, `length` is the buffer size in bytes, and `sampleRate` must be 32000. The method returns a `ZoomVideoSDKErrors` value. The answer is therefore bytes: a chunk of 640 16-bit mono samples is passed with a `length` of 1280.